An airline's Claude-powered rebooking agent has 400 eval cases. Its developer worries that picking the best round by the held-back score, round after round, leaves that score influenced by the choosing. He wants one final figure that played no part in selection.

The `/claude-api hillclimb` workflow in Claude's `claude-api` skill offers an optional three-way split for large sets of about 150 or more cases. Train remains the set whose transcripts are read to propose changes. A third slice, called validation, is scored each round to pick the winner. Test is held back until the end, so its number is untouched by round selection. His set is large enough and his goal matches the condition. For most evals the extra bookkeeping isn't worth it, and the default train/test split, in which test picks the winner, is the lighter choice.